The Epiq Access plugin for Claude supports three kinds of work request management, as its Claude marketplace listing shows. Users can track the requests that they submitted themselves ("Show me my open work requests."). They can monitor requests across projects ("Show my team's work requests."). They can also view, approve and reject requests, and the sample prompt for that use is "Approve request 12345."